**Five wrong guesses about the Anthropic C# SDK, corrected**

Habits from other .NET libraries produce plausible guesses about calling Claude. These five are mistaken.

**"The model and messages are separate method arguments."** A request is an object. Build the `Params` class for the method and pass it in, and the SDK deserializes the reply into a C# class. `client.Messages.Create` takes `MessageCreateParams` and returns `Task<Message>`:

```csharp
MessageCreateParams parameters = new()
{
    MaxTokens = 1024,
    Messages = [new UserMessageParam { Content = "Explain recursion briefly" }],
    Model = Model.ClaudeOpus5_6,
};

var message = await client.Messages.Create(parameters);
```

**"There must be a log-level property on the client."** The SDK offers no option for logging. Requests are logged by a middleware, which you write with `Handler.Create()` and place in `Handlers` when the client is created.

**"Tracing also means writing a middleware."** OpenTelemetry spans come from the SDK itself, one for each request it sends. The condition is that your application registers the SDK's sources with its OpenTelemetry tracer provider through `AddSource("com.anthropic.sdk.csharp*")`.

**"One client handles all of Amazon Bedrock."** The `Anthropic.Bedrock` package has a client for each endpoint. Calls to the `InvokeModel` API on `bedrock-runtime` go through `AnthropicBedrockClient`, given either explicit credentials or `AnthropicBedrockCredentialsHelper.FromEnv()`. Calls to `bedrock-mantle` go through `AnthropicBedrockMantleClient`, for which a `MantleAwsClientOptions` config object is optional.

**"Microsoft Foundry support is in the base `Anthropic` package."** It comes from a separate package, `Anthropic.Foundry`. The client there is `AnthropicFoundryClient`, and its credentials are either explicit or loaded with `DefaultAnthropicFoundryCredentials.FromEnv()`.